A coding assistant built on the Claude API may receive a greeting in one request and a very hard debugging problem in the next. The hard request is the kind that thinking can help with, while the greeting may need none. Leaving that decision to Claude, both whether to think and for how long, is what adaptive thinking does. On a model that supports it, such as Claude Opus 5.6 (`claude-opus-5-6`) or Claude Sonnet 4.6 (`claude-sonnet-4-6`), the Messages API setting is `thinking: {"type": "adaptive"}`.